Hannah maintains a marketplace page that lists MCP servers drawn from the MCP Registry. For one email server her code shows `1.0.0` as the current release, yet the Registry has marked a newer publication, `2025-06-18`, as "latest". She wonders which one to trust.

As an MCP Registry aggregator, her marketplace SHOULD follow the mark: when one of two compared versions is marked as "latest", it is treated as the later one. The Registry sets that mark when a server is published. It tries to parse the version as a semantic version and marks it "latest" if appropriate, and a version that fails to parse is always marked "latest". That explains why the non-semantic date carries the mark here. Hannah should show `2025-06-18` as the current release.

The rule is a recommendation, and the Registry is still in preview, with breaking changes or data resets possible.